Before an Android app built on the Zoom Meeting SDK switches to a custom interface, three things should be stable: auth, meeting state transitions and permissions. The earlier step, confirming that a meeting can be joined or started for the first time, is done with the default UI. This sequence is the advice of `zoom-meeting-sdk-android`, a skill in the partner-built Zoom plugin for Claude in Anthropic's `anthropics/knowledge-work-plugins` repository, which words the first step as "Use **default UI** first for first successful join/start validation."